**Q: Starting a fresh agent on Claude Managed Agents. Can Claude ask me the questions instead of me working out the setup alone?**

Yes. The `claude-api` skill, an open-source Agent Skill bundled with Claude Code, has an onboarding flow built that way. Start it with this subcommand:

```text
/claude-api managed-agents-onboard
```

The flow is an interview-driven walkthrough for setting up a new Managed Agent. Keep in mind that Claude Managed Agents is in beta. It is the Anthropic-hosted surface for server-managed stateful agents, with tool execution hosted by Anthropic, persistent agent configs, and a sandbox for each session.